**Isn't extended thinking a beta feature? I'm about to import the beta types and call `add_beta()` in my Claude Rust project.**

Skip both. Although the Claude API Rust SDK as a whole is in beta, a request with adaptive thinking uses the regular Messages client, with no `client.beta()` and no `add_beta()` call. The types live in `anthropic::types::messages`:

```rust
use anthropic::types::messages::{
    ContentBlock, EffortLevel, OutputConfig, ThinkingConfigAdaptive, ThinkingDisplayMode,
};

let params = params.thinking(ThinkingConfigAdaptive::new().display(ThinkingDisplayMode::Summarized));
let message = client.messages().create(params).await?;
```

`OutputConfig` and `EffortLevel` are for setting effort, and `ContentBlock` is for matching on the blocks of the response. Which thinking settings are accepted varies by model.